**Q: I've heard Fable can finish things that Opus and Sonnet can't, however high you set their effort. True, and should I then use it for everything in Claude Code?**

The first part is true according to Anthropic's testing, which Lydia Hallie of the Claude Code team reported in her July 7, 2026 article (where she names Claude Fable 5 as one of the larger models). Fable finished jobs that Opus and Sonnet could not reach at any effort level, the setting for how much work Claude does. Hallie writes that Fable pulls furthest ahead on long, multi-step work.

She doesn't recommend it for everything. Fable costs the most per token, so she advises saving it for the work that genuinely needs it.